Token lifetimes in Claude Platform Linked billing (beta) work on two clocks. A customer's OAuth access token is valid for 1 hour at most, and you renew it before expiry by sending the refresh token to the token endpoint, which returns a new pair. The refresh token's clock starts at the code exchange that linked the customer and runs for at most 1 year. Refreshing never extends it, so link the customer again before it runs out.